Building inspectors use a tablet app that sends Claude site photos, blueprint documents, a permit lookup function and a growing chat. The developer assumed only plain text could be reused between turns and began replacing photos with written descriptions.

That workaround is unnecessary, since prompt caching on the Claude Messages API covers most blocks in a request:

- Tool definitions in the `tools` array
- Content blocks in the `system` array
- Text blocks in `messages.content`, in user and assistant turns
- Images and documents in `messages.content`, in user turns
- Tool use and tool result blocks in `messages.content`, in user and assistant turns

Each can be cached automatically, with one top-level `cache_control` field, or explicitly, with `cache_control` on the block. Empty text blocks cannot be cached, so a blank caption is no place for the marker. Adding or removing an image invalidates the cached messages.